A user who wants to approve Claude's Gmail, Google Calendar, and Google Drive actions personally should use Manual. The alternative lets these Google Workspace connector actions go ahead with no prompt unless the organization demands approval or an automated check marks an action as risky. That check is not a guarantee, since risky actions can get past it. The setting in which Claude acts without asking under those conditions is called Auto mode.